**Matching version numbers, different availability: Fable and Mythos on Google Cloud**

Versions 5, 5.1 and 5.2 exist for two model families on Claude Models on Google Cloud (Google managed), which Google operates within Agent Platform. The family with limited availability at all three versions is Claude Mythos, called as `claude-mythos-5`, `claude-mythos-5-1` and `claude-mythos-5-2`. The other family is Claude Fable, called as `claude-fable-5`, `claude-fable-5-1` and `claude-fable-5-2`. None of these six IDs ends in a date.